**What should correct output look like when I print a Claude Enterprise MCP tunnel's CA fingerprint? I expected uppercase pairs separated by colons.**

Expect one unbroken string of 64 lowercase hexadecimal characters. It is the SHA-256 fingerprint of the certificate authority (CA) certificate. The Helm, Docker Compose and own-server-certificate commands all finish with the same formatting steps, as in this version for your own server certificate:

```bash
openssl x509 -in ca.crt -noout -fingerprint -sha256 | cut -d= -f2 | tr -d : | tr A-F a-f
```

Here `tr -d :` removes the colons and `tr A-F a-f` lowercases the letters. Compare the result with the CAs under **Certificates** on the tunnel's page to see which belongs to the install. These commands are for release 3.0.0 or later. On older releases, your Anthropic account team provides the fingerprint.